**Why an interface over a Claude message type stops compiling in `@anthropic-ai/sdk` v1**

This declaration was valid with versions of the Claude API TypeScript SDK below 1 and fails after the upgrade:

```typescript
interface StoredMessage extends Anthropic.MessageParam {
  id: string;
}
```

The base type has become a union with one member per role, and unions cannot follow `extends` on an interface or `implements` on a class. When the record always has the same role, build on that role's type, for example `AssistantMessageParam`. When it can have any role, switch to a type alias: `type StoredMessage = Anthropic.MessageParam & { id: string };`.